**One repo per Claude project, or can I attach several?**

Several are fine. Claude's GitHub integration accepts multiple repositories in the same project, and the same goes for a single chat. This helps when a development task spans codebases, for example a frontend repo and a backend repo, and you want Claude to have the full picture. One limit applies: the repositories have to fit within Claude's context window, the amount of content Claude can take in at once. Use the file browser to choose the files and directories central to your task, and leave out unnecessary ones to stay within token limits.